Requests made while a Claude product completes a user's task in an Anthropic-hosted browser look largely like ordinary browser requests, because a real browser on Anthropic's infrastructure sends them with the User-Agent header of the browser itself. One addition to the header signals that a hosted Claude agent is in control. That added token, the mark of this agentic browser use, is Claude-Agent.